An operations engineer at a ticketing company supplies a storage bucket from the company's own cloud account for Claude Platform to use. Colleagues occasionally tidy up cloud settings, and she worries that the bucket could stop working without anyone noticing. Her workaround is a weekly calendar reminder to look at it.

Organization webhooks, which are in beta, can replace the reminder. Anthropic runs a daily check on buckets used as customer-owned storage, and two event types added on November 23, 2026, report the outcome:

- `external_storage.failed` is sent when a bucket fails the check.
- `external_storage.recovered` is sent when it passes again.

Her webhook handler can open an incident on the first event and close it on the second. The check is daily, which she should allow for when deciding how soon to expect either event.